The Wealth.com plugin, an estate-planning tool for financial advisors who use Claude, names six key capabilities in its Claude marketplace listing:

- Client lookup
- Estate snapshots
- Risk analysis
- Executive summaries
- Annual Tax Lookback reports
- Document intelligence, which covers wills, trusts, tax returns and statements